**Does it matter whether I include a thread ID on `user.interrupt`? And how far does the interrupt reach when workflows are active?**

In Claude Managed Agents (beta), omitting `session_thread_id` (`sessionThreadId` in Java, `sessionThreadID` in PHP, `SessionThreadID` in C# and Go) and passing the primary thread's ID both stop the agent's current turn. In Python:

```python
client.beta.sessions.events.send(
    session_id,
    events=[{"type": "user.interrupt"}],
)
```

The interrupt ends no workflow run, meaning a background execution of a program that the agent wrote to run many agents. Each run might keep going or pause, and the events might not reveal which: a paused run might still appear as running. Its lifetime keeps passing while paused, so it can end with `timeout_error`. A run that ends after the interrupt still sends `workflow_run.status_ended`.